**What Anthropic's guide calls the best prompt**

Anthropic's "Best practices for prompt engineering for 2026" (November 10, 2025) concludes that "the best prompt isn't the longest or most complex." The best one, it says, "achieves your goals reliably with the minimum necessary structure." The guide advises starting with the core techniques, such as being clear and providing context, and layering in advanced techniques only when they solve a specific problem.